The `data-consolidate` skill in the Claude for Manufacturing plugin has a freshness check that the plugin treats as mandatory rather than nice-to-have. The explanation appears in the access ladder of the plugin's `custom-connector` skill, a seven-tier ranking of ways to reach a plant system's data. Describing Tier 7, the scheduled export contract, the ladder warns that exports stop running silently, and it gives this as the exact reason the check is required.